An advisor who wants proposed buys and sells for a client, with the decision left in the advisor's own hands, gets exactly one draft plan and no orders. Trade execution is listed as out of scope, the draft is not advice, and an alternative plan appears only on request, set beside the first. These limits belong to portfolio-rebalance-review, the portfolio review skill in Claude for Financial Advisors, a plugin from Anthropic.